`BetaManagedAgentsSessionRequiresAction` is the stop reason that keeps a C# event loop running when a Claude Managed Agents (beta) session goes idle. Test for it on `StopReason.Value` of a `BetaManagedAgentsSessionStatusIdleEvent`. An idle event with any other stop reason finishes the loop, and so does a `BetaManagedAgentsSessionStatusTerminatedEvent`. Print the idle event's `StopDetails` too, because it can show a refusal.

```csharp
// Cases of switch (e.Value)
case BetaManagedAgentsSessionStatusIdleEvent idle:
    Console.WriteLine($"Idle: {idle.StopReason.Type.Raw()} {idle.StopDetails}");
    done = idle.StopReason.Value is not BetaManagedAgentsSessionRequiresAction;
    break;
case BetaManagedAgentsSessionStatusTerminatedEvent:
    done = true;
    break;
```